**`compactionControl` and `compaction_control:` stopped working before they were removed**

`compactionControl` (TypeScript) and `compaction_control:` (Ruby) configured client-side compaction, meaning conversation summarizing from the client, in the Claude SDK tool runner. Both were disabled ahead of their removal for API version `2026-10-21`. The TypeScript option stopped working in v0.129.0, where passing it threw an `AnthropicError`. The Ruby keyword stopped working in v1.74.0, where passing it raised an `ArgumentError`. Server-side compaction is the replacement in both SDKs.